**Receiving raw video frames in C++ with the Zoom Video SDK**

An application that wants raw video from the Zoom Video SDK for Windows must handle two things: every incoming frame, and the moments when the video is switched on or off. Frames arrive as a `YUVRawDataI420*` in one callback, while on/off changes arrive as a `RawDataStatus` in another:

```cpp
void onRawDataFrameReceived(YUVRawDataI420* data) override {
    // Convert YUV420 to RGB and render
}

void onRawDataStatusChanged(RawDataStatus status) override {
    // Handle video on/off
}
```

As the Zoom plugin's `video-sdk/windows` skill shows, both overrides belong in a class that implements `IZoomVideoSDKRawDataPipeDelegate`.